Legal hasn't yet cleared the new brand name for a pet-sitting message composer, but the developer reasons that Anthropic's review gives him a buffer: submit today, and the name appears only after approval. The app is live on Linked billing, the beta Claude Platform OAuth feature through which customers' linked organizations pay for requests billed to them.

There is no buffer. A change to a live app takes effect the moment the Claude Console saves it, so customers see the new name before the review is over. The status reads **In review** meanwhile, and new connections are limited to test users until Anthropic approves.

The same timing applies to the other reviewed fields, which are the logo, homepage, and redirect URIs. He should click **Save and send** only when the name may be public. An organization with invoiced billing gets no review of the change at all.